**Q: We're reorganizing, so lots of Greenhouse accounts, departments and offices need changing at once. I believe the Claude connector has batch tools for edits and for switching users off. Is that right?**

That's right. The Claude marketplace listing for the official Greenhouse MCP server, which connects Claude to a Greenhouse recruiting workspace, shows both kinds.

The bulk update tools are `bulk_update_users`, `bulk_update_departments`, `bulk_update_offices`, `bulk_update_openings`, `bulk_update_custom_field_options` and `bulk_update_blocked_spam_sources`.

For user management there are three more: `bulk_activate_users`, `bulk_deactivate_users` and `bulk_revoke_permissions_users`. Deactivating users and revoking their permissions are listed as separate tools, so switching accounts off corresponds to `bulk_deactivate_users` and removing permissions to `bulk_revoke_permissions_users`.